**Q: Our eval is ready and we have several competing latency fixes. My understanding was that `latency-optimize` only deals with one idea at a time. True?**

No. The claude-api skill includes a search reference in `shared/latency-optimization/` for the case where many changes are weighed against each other on an eval, the project's test of answer quality. Trying a single idea and running an unattended search are both intended uses of the workflow.

The usual ground rules hold during a search. A candidate counts as a win only when the eval shows quality held and a measurement shows the wait fell on your workload. Billed runs need your yes, and a budget you name covers every run inside it and nothing beyond it.